On a team building a warehouse inventory bot, a backend developer can see the connection that links their Claude agent to the private stock server. He can open its details in the Claude Console, yet he can't replace its token or add a certificate, and he suspects a browser bug.

The cause is his role. For MCP tunnels on Claude Platform, a research preview feature that routes traffic to MCP servers in a private network, changes require the admin role in the organization. Admins can create and archive tunnels, rotate the tunnel token, and manage certificates. The developer role can view the **MCP tunnels** page and tunnel details, but cannot change them.

To get the token rotated or the certificate registered, he asks a colleague with the organization's admin role to do it, or has that role granted to him.